Claude Managed Agents is the product used by a large North American software company quoted on Anthropic's enterprise page. The company said: "We saw 12 hours of prototyping work collapse into about 20 minutes. Then your whole team can jump in and refine it together." For this customer the page reported a 97% reduction in prototyping time and 30+ concurrent agent tasks from a single task board.